**Why tool names and descriptions affect discovery**

If a Claude Agent SDK agent with a large tool catalog misses a tool that it should have found, look at how that tool is named and described. Those two pieces of text are what the agent's search queries are matched against. The mechanism responsible is tool search, which keeps definitions out of context while it is active and loads the relevant ones only after the agent searches for them.